`web_search` and `web_fetch` are the two web tools in the Claude Managed Agents built-in toolset, `agent_toolset_20260401`. An agent whose job reads live web data, such as current competitor prices, needs both set to `enabled: true`. Leave them off when the job as described does not need the web. The TypeScript entry below belongs in the `tools` array of the beta method `client.beta.agents.create`.

```typescript
{
  type: "agent_toolset_20260401",
  default_config: { enabled: true, permission_policy: { type: "auto" } },
  configs: [
    { name: "web_fetch", enabled: true },
    { name: "web_search", enabled: true },
  ],
}
```